**My Claude Managed Agents dream failed partway. Is my original memory store now half rewritten? And I figure the partial output gets rolled back?**

Neither happens. A dream, the research-preview job that reorganizes memory using past session transcripts, never modifies or deletes its inputs. The failed run made no changes to your original store or to the sessions you supplied.

The output memory store is not rolled back either. When a dream ends as `failed` or `canceled`, that store stays as it is, with whatever partial contents were written before the run stopped. You can inspect it to see how far the pipeline got. If the partial store is of no use, clean it up yourself through the Memory Stores API.